Rental listings for a property-comparison app come from sites that build their content with JavaScript, so the developer's scraper returns nearly empty pages. His company reaches Claude through Claude Platform on AWS.

The browser use tool is meant for such pages. Claude works with the page's structure and with screenshots, while the application executes each call in its own browser automation. On Claude Platform on AWS the tool is available through the Messages API with 11 models: Claude Fable 5.2, Claude Fable 5.1, Claude Fable 5, Claude Opus 5.6, Claude Opus 5.5, Claude Opus 5, Claude Opus 4.8, Claude Sonnet 5.6, Claude Sonnet 5.5, Claude Sonnet 5 and Claude Haiku 5.5.

He selects one of them and declares the toolset in `tools`, leaving out `name`:

```json
{"type": "browser_toolset_20260801"}
```